Sending a document or an image to an agent in Claude Managed Agents (beta) takes the same event as sending text, which is `user.message`. Setting a result for the agent to work toward is done with `user.define_outcome`. If the agent has to be stopped midway through running, no workflow run is ended as a consequence, and the event for that stop is `user.interrupt`.